**Tracking what each thread of a Managed Agents session is doing**

Following individual threads in a Managed Agents session (beta, Claude API) means watching four transitions, each identified by the thread's `sthr_` ID in `session_thread_id` and by `agent_name`. A thread that starts executing produces `session.thread_status_running`. One that yields and waits for input produces `session.thread_status_idle`. After a transient error the thread retries automatically, which shows as `session.thread_status_rescheduled`. Once a thread has ended and takes no more input, the event is `session.thread_status_terminated`. List Events accepts these names as filters:

```
GET /v1/sessions/{session_id}/events?types[]=session.thread_status_idle&types[]=session.thread_status_terminated
```